# Code review: defaults in an MCP `elicitation/create` request

A developer submitted this TypeScript request, which uses Model Context Protocol (MCP) elicitation to ask the user for input through a form. The review applies the rules of proposal SEP-1034 (created 2025-07-22, Final), a historical record that defers to the current MCP specification for authoritative requirements.

```typescript
await client.request("elicitation/create", {
  message: "Configure email reply",
  requestedSchema: {
    type: "object",
    properties: {
      cc: { type: "string", title: "CC", default: ["john@company.com"] },
      tone: {
        type: "string",
        enum: ["formal", "casual"],
        enumNames: ["Formal", "Casual"],
        default: "Formal"
      }
    }
  }
});
```

**Placement is right.** A pre-filled form is requested by putting `default` on the individual properties inside `requestedSchema`, as this code does.

**The `cc` default has the wrong type.** This property is a StringSchema, whose new field is declared `default?: string`, and a default must match its schema type. The array should become a plain string. StringSchema also offers optional `description`, `minLength`, `maxLength` and `format`, where `format` is "email", "uri", "date" or "date-time".

**The `tone` default is not a valid enum value.** This property is an EnumSchema: `type: "string"` with a required `enum` array and optional `title`, `description` and `enumNames`. Its default must be one of the `enum` values. "Formal" appears only in `enumNames`, so the correct default is "formal".

The corrected properties are:

```typescript
properties: {
  cc: { type: "string", title: "CC", default: "john@company.com" },
  tone: {
    type: "string",
    enum: ["formal", "casual"],
    enumNames: ["Formal", "Casual"],
    default: "formal"
  }
}
```